A real-estate listing editor repaints its description box each time the agent produces a few more words, so the Go server needs the full partial text rather than only the newest fragment. Claude Managed Agents live previews supply it through the Anthropic Go SDK's `anthropic.BetaManagedAgentsEventAccumulator`. Whenever an `event_delta`, an event carrying a fragment of a message, arrives, `acc.AgentMessageText(event.EventID)` gives the agent message's text received so far.

```go
var acc anthropic.BetaManagedAgentsEventAccumulator
for stream.Next() {
    event := stream.Current()
    acc.Accumulate(event)
    if event.Type == "event_delta" {
        fmt.Println(acc.AgentMessageText(event.EventID))
    }
}
if err := stream.Err(); err != nil {
    panic(err)
}
```

The argument is the delta's `EventID` field, which serves as the lookup key. Because the result already includes the earlier fragments, the editor replaces the box's contents instead of appending. The stream is opened with `EventDeltas: []anthropic.BetaManagedAgentsDeltaType{"agent.message"}`, and `Accumulate` is called on every event.